**Am I right that answers from Aptus.AI - NextOS come back only in Italian, as a bare list of links?**

No, on both counts. Each answer from the Aptus.AI - NextOS plugin is a report written in your language, which can be Italian, English or French. The report states what each legal source it found provides, gives short verbatim quotations from it, shows the in-force status of the act (whether it is in force), and includes a link to the full text on the Aptus.AI platform. The links are therefore one of four elements, alongside the account of each source's content, the quotations and the status.